An operations engineer for a code-review bot on Claude Platform maintains a dashboard of account events. The bot's workspace is encrypted under the company's own key, and he wants to learn when Anthropic keeps a record outside that key and why. His current plan is a calendar reminder to email someone and ask.

The Compliance API Activity Feed carries this information. For every instance in which Anthropic preserves records outside a customer-managed encryption key (CMEK), a corresponding Activity Feed event is generated, with a reason code conveying the purpose of the preservation.

He can watch that feed and read the reason code on each preservation event. Preservation under Anthropic-managed encryption is limited to three narrow cases: legal retention requirements, exigent risk of serious harm, and violations of Section D.4 of Anthropic's Commercial Terms of Service or equivalent terms.